An admin console for an insurance brokerage shows every Claude extension with buttons for uploading, deleting and setting access. The developer needs a rule for which rows get working buttons.

The Claude Enterprise Plugins API provides one through `owner.type`. When the value is `organization`, the plugin can be managed through the API. One exception applies: if its marketplace (the container it lives in) is synchronized from Git, it cannot receive uploads or be deleted there, so those two buttons stay disabled. Access is governed by the plugin's installation settings, read with `GET /v1/organizations/plugins/{plugin_id}/installation_settings`.

This Python SDK call lists the organization-owned plugins, using an Enterprise Admin API key with `read:plugins`:

```python
client = anthropic.Anthropic()

plugins = client.organization.plugins.list(owner_type="organization", limit=20)
for plugin in plugins:
    print(f"{plugin.id}: {plugin.name}")
```